**Worked example: finding a Vault project before asking Harvey about it**

Consider a lawyer who has added Harvey to Claude. Harvey appears in the Claude marketplace as an integration that brings Harvey's legal intelligence into Claude, with three stated uses: answering legal queries, searching vaults, and doing research. The connection runs through the Harvey MCP server, which offers Harvey's functions to Claude as named tools.

The lawyer wants an analysis of one Vault project but is unsure which projects are available. For this situation the server exposes discovery tools, which list the resources that a user can access. List Vault Projects shows the available Vault projects. With the right project identified, the analysis question fits Ask Harvey About Vault Project.

Later a research question comes up. The other discovery tool, List Knowledge Sources, shows which knowledge sources are available; the marketplace listing says that research questions are supported for select knowledge sources. After checking that list, the lawyer's question fits Ask Harvey With Knowledge Source.

A final question is a general legal one, tied to neither a Vault project nor a knowledge source. The tool whose name matches it is Ask Harvey.

Across the session, all five of the server's tools have come into play: List Vault Projects, Ask Harvey About Vault Project, List Knowledge Sources, Ask Harvey With Knowledge Source, and Ask Harvey.